**Upgrading to Claude Team: the automatic prorated refund**

The upgrade to a Claude Team plan from Pro, Max, or Ultra cancels your individual subscription automatically. You receive a prorated refund for the unused portion of your billing period, and you don't need to request it manually. Any prepaid usage credits on the individual account are refunded as well. Subscriptions bought through the Apple App Store are an exception, since they can't be upgraded to Team in place and their refunds must be requested from Apple.